**How do I invoke `reseal`? Is it run from the host?**

*Docker Compose install of self-hosted Claude Managed Agents, fixing `no encryption key is configured` during a rollback. I've copied the key to the old `.env` and taken the old stack down.*

It runs inside the `cma-server` container, so start that first. Both commands belong in the new Compose directory:

```bash
docker compose up --build -d cma-server
docker compose exec cma-server sh -ec '
  case "$(uname -m)" in x86_64) plat=linux_amd64 ;; aarch64) plat=linux_arm64 ;; esac
  exec "/opt/cma-server/bin/$plat/cma-server" reseal -config /etc/cma-server/config.yaml'
```

The `case` line picks the binary for the architecture: `linux_amd64` for `x86_64` and `linux_arm64` for `aarch64`. `reseal` then encrypts any secrets that are still unencrypted. Redeploy the old release afterward.